Somebody at a car-rental booking company pasted a connection secret into a team chat by mistake. The on-call developer wants to replace it from a script, check which connections to internal MCP servers exist, and retire one left over from a pilot.

All three jobs belong to the Tunnels REST API, the management interface for MCP tunnels on Claude Platform (research preview, access by request). It lives at `/v1/tunnels` and supports:

- creating, listing and archiving tunnels
- registering CA certificates
- revealing or rotating the tunnel token

The developer rotates the tunnel token to replace the exposed one, lists the tunnels to review them, and archives the pilot tunnel. Each call needs an access token with the `workspace:manage_tunnels` scope from Workload Identity Federation, plus the headers `anthropic-version: 2026-10-21` and `anthropic-beta: mcp-tunnels-2026-06-22`.